**The agent that lost its brochure**

A travel agency runs an itinerary assistant in a Claude Managed Agents session. Early on, a planner shared a hotel brochure PDF as a link. Later the agent kept working but no longer drew on the brochure.

In between, an organization admin had turned off **Allow images and PDFs by URL** on the Claude Console's **Capabilities** page. While it is off, the agent carries on without any image or PDF that has a `url` source, even one sent when the setting was still on.

Re-enabling the setting does not return the dropped file. The planner must send the brochure again in a new message. Base64 and `file_id` sources keep working with the setting off, so either is an option. The setting exists only on the Claude API, Claude Platform on AWS, and Claude Models on Google Cloud (Anthropic managed).